**Case study: a request for a trend chart when only the lite report exists**

Four rounds into a `/claude-api hillclimb` session, the claude-api skill's loop for raising a Claude app's eval score, a product lead asks to see the score plotted over time and each round's diff on the page.

The first thing to establish is which builder produced the report. Two exist, both run with `node` or `bun` on `.claude/hillclimb/<flow>/`, with paths relative to the skill's base directory:

- `shared/evals/report/build-report.mjs`, the full viewer, chosen whenever it is on disk
- `shared/evals/report/build-report-lite.mjs`, the fallback

Had the full viewer been available, the request would already be met. Its self-contained `report.html` includes trend charts and per-round diffs, together with an exec-summary table and side-by-side transcript comparison. On this machine only the lite builder is present. Its report has a summary table and per-case rows that carry the primary metric for each round and link to the trace files, with no chart and no diff on the page.

The response is an extra page in addition to the standard report. It sits beside `report.html` and is built by following "Pages beyond `report.html`" in `shared/evals/report/SCHEMA.md`. Overwriting `report.html` with the custom chart is ruled out: additional pages never stand in for it. The same handling covers a dashboard or anything else the report does not show, and such a page is built when someone asks for it, as the product lead did here.

The regular routine is unchanged. `report.html` continues to be regenerated every round alongside the status table.